An administrator might record an attestation for a security control, switch it to another value later, save it once more, and finally clear it. In another case the attestation ends automatically with nobody touching it. The Activity Feed of Anthropic's Compliance API files all of these Security posture events under a single activity type, which code can select by this value:

```json
"type": "org_security_control_attestation_updated"
```